**Windows, Claude Code CLI. Every tap of Backspace wipes out an entire word. Fix?**

Set this environment variable for Claude Code:

```
CLAUDE_CODE_BS_AS_CTRL_BACKSPACE=0
```

The cause is your terminal: it sends the control character `^H` when you press plain Backspace. On Windows, Claude Code reads `^H` as Ctrl+Backspace, which deletes the previous word, unless `TERM_PROGRAM` is `mintty` or `TERM` is `cygwin`. With `CLAUDE_CODE_BS_AS_CTRL_BACKSPACE` set to `0`, Backspace erases a single character per press, and Ctrl+H also erases a single character. Take care with the value: `0` is the one for this symptom, while `1` addresses the reverse problem on macOS and Linux, where Ctrl+Backspace removes only one character.